Kwame maintains a build system and plans three rules with the hookify plugin: one for shell commands, one for code edits and one for the moment Claude finishes working. He needs to tell each rule when to fire.

That is the job of the required `event` field. The writing-hookify-rules skill, in Anthropic's claude-plugins-official repository, allows five values. `bash` covers Bash tool commands. `file` covers the Edit, Write and MultiEdit tools. `stop` fires when the agent wants to stop. `prompt` fires when the user submits a prompt. `all` covers all events.

Kwame's shell rule therefore uses `event: bash`, his edit rule uses `event: file`, and his end-of-work rule uses `event: stop`. The frontmatter of the shell rule could include:

```yaml
event: bash
pattern: rm\s+-rf
```